**The `tinysend-onboarding` skill**

`tinysend-onboarding` is the getting-started skill in the Tinysend plugin for Claude. It gives Claude three instructions: find the newsletters that the connection may use, offer to start a newsletter when there are none, and say what sending does. The skill is meant for when a person first connects tinysend or asks what it can do.